Headers, the query string and the body are the three places where an undocumented parameter can go on a Claude API request, and the Anthropic Java SDK has a write method and a read method for each. Writing happens on the builder of a params class like `MessageCreateParams`, with trusted input only for security reasons, and reading happens on the object after it is built. A header goes in through `putAdditionalHeader()` and comes out through `_additionalHeaders()`. A query parameter uses `putAdditionalQueryParam()` and `_additionalQueryParams()`. A body property uses `putAdditionalBodyProperty()` and `_additionalBodyProperties()`.